Access Transparency has a gap on Claude Platform: at present it produces no record for safety data held in a bucket. For a platform that offers Enterprise Frontier Safeguards (EFS), the consequence is that its customers' Sealed Safety Data has no Access Transparency record. The Access Transparency records that do exist reach the platform through its Compliance API Activity Feed, and the platform shouldn't expect one for that data among them.